The Atlan plugin for Claude Code counts three kinds of work on data assets among its core capabilities. Semantic search runs across the user's Atlan data catalog. Lineage traversal follows an asset in both directions, upstream toward where its data comes from and downstream toward what depends on it. Asset metadata updates let the user change the information recorded about an asset in the catalog.